Section 9.4, Statistical Analyses, is generated by Claude in Step 4 of the clinical-trial-protocol skill in Anthropic's anthropics/healthcare repository. It runs to about 400 lines, and all subsections from 9.4.1 to 9.4.9 must be written with detailed methods. Subsection 9.4.1, General Approach, summarizes categorical variables as n (%) and continuous variables as mean ± SD, median, range/IQR, min and max. For inference it sets alpha at 0.05, two-sided unless specified, and gives 95% confidence intervals for treatment effects.